**Q: I write every volunteer email from scratch. Can Claude give me a reusable set, and what would it cover?**

It can. The communication library that Claude produces in Claude Academy's volunteer management example holds 12 ready-to-use email and message templates. They cover:

- Welcome sequences
- Training reminders
- Monthly newsletters
- Check-in requests
- Appreciation messages
- Event invitations
- Emergency communications

Each template comes with customization guidance and a suggested sending schedule, so staff can see how to adapt a message and when to send it. The nonprofit in the example asked for a warm but professional tone across all its documents, and you can state your own communication preferences when you give Claude context.